**Can Terraform-style automation bootstrap admin access with no human step?**

*I'd like our pipeline to set up its own access to Anthropic's Admin API from scratch, then run unattended with no browser login.*

Unattended running works, but one step is manual. Automated workloads authenticate through workload identity federation: a federation rule with `oauth_scope: org:admin` that targets a service account whose `organization_role` is `admin`. A human has to create that one rule in the Claude Console.

After that, no interactive login is involved. Set the federation environment variables (`ANTHROPIC_FEDERATION_RULE_ID`, `ANTHROPIC_ORGANIZATION_ID`, and `ANTHROPIC_IDENTITY_TOKEN_FILE` or `ANTHROPIC_IDENTITY_TOKEN`) and construct the SDK client with no arguments. The SDK or the `ant` CLI exchanges your JWT for an access token automatically and refreshes it before expiry. By default, a JWT with a `jti` claim is accepted once, so supply a fresh one for each new process and refresh.